**Q: How do I install the Zoom plugin for Claude, and which files define it?**

Install the plugin's directory as a local Claude plugin. That directory is `partner-built/zoom-plugin` in Anthropic's GitHub repository `anthropics/knowledge-work-plugins`.

Two files at the plugin's root matter for setup. The plugin manifest is at `.claude-plugin/plugin.json`, and the Zoom MCP connectors bundled with the plugin are defined in `.mcp.json`. In the directory layout they appear like this:

```text
Zoom Plugin/
├── .claude-plugin/plugin.json
├── .mcp.json
```

Installing the directory is not the last step if you want the bundled MCP servers. Before using them, you export bearer tokens for the Zoom surfaces you want Claude to use.